**Inherited code sends `between_tools`. What does it do, and will it survive an upgrade?**

*I'm new to this repo and found the line below in our Claude Sonnet 5.5 client.*

```text
thinking: {"type": "between_tools"}
```

On Claude Sonnet 5.5, that setting switches thinking off. It won't survive a move to Claude Sonnet 5.6, which answers with a 400 error. The error message begins with this sentence, which is useful when searching logs:

```text
"thinking.type.between_tools" is not supported for this model.
```

Claude Sonnet 5.6 can't run without thinking, so no other value restores the old behavior. Before switching models, remove the `thinking` field or change it to `thinking: {"type": "adaptive"}`, and move to `low` effort.